Caching, streaming and limits get no exemption from checking in Claude API latency work. Each is held to the same standard as any other change, because every workload differs. Calling one of them "free" or "safe" is a mistake until the project's eval, its test of answer quality, shows that quality held on that workload. Counting it as a win also requires a measurement showing that the wait fell. Where a project has no eval, such changes remain proposals and their timings carry the label "quality not checked".